Priya builds a document-drafting product, and a customer asks which encryption key and which storage bucket are in use for them in each part of the world. She has been answering from a spreadsheet that keeps going stale.

The Claude API answers this directly with the Get Google-Managed Data Controls endpoint. It returns one user profile's encryption keys and storage buckets for Claude on Google Cloud's Agent Platform, together with each region's status. Priya puts the profile's ID, which starts with `uprof_`, in the `user_profile_id` path parameter:

```http
GET /v1/user_profiles/{user_profile_id}/providers/google/data_controls
anthropic-beta: google-managed-data-controls-2026-09-01
```

The endpoint is in beta, so the `anthropic-beta` header shown above is required. The response is a `BetaGoogleManagedDataControls` object, with keys under `cmek` and buckets under `storage`.